The `description` field in a Claude skill's skill.md file states what the skill does and when to use it. It is required, sits in the YAML frontmatter at the start of the file, and has a maximum of 1,024 characters. The field is critical, because Claude uses it to determine when to invoke the skill.

```yaml
description: Apply Acme Corp brand guidelines to presentations and documents, including official colors, fonts, and logo usage.
```